Answering the wait call and finishing the slow call happen in a single `user` message when an async tool's work ends after Claude called `wait`. On the Messages API, that message holds two `tool_result` blocks, each with its own `tool_use_id`:

```json
{ "role": "user", "content": [
  { "type": "tool_result", "tool_use_id": "toolu_02", "content": "A result arrived." },
  { "type": "tool_result", "tool_use_id": "toolu_01", "content": "227 passed, 1 failed: test_login" }
] }
```

In this example `toolu_02` is the `wait` call and `toolu_01` is the earlier `run_tests` call, which had been answered with `status: "running"`. Async tools work on Claude Opus 4.8 and newer models.